A note left on a dismissed finding has two audiences in Claude Security (beta, Claude Enterprise): later human reviewers, and Claude, which reads it and uses it for that Project. Together with the chosen reason, whether false positive, accepted risk, duplicate, or something else, it builds an audit trail. Marking a finding fixed is the other triage option besides dismissal. The record of who changed a finding and at what time, kept for audit and compliance, is the finding's History.